The Zoom plugin's "Send Raw Audio" example for the Windows Video SDK attributes choppy virtual-mic audio to inconsistent send timing. Its fix is to hold precise 20 ms intervals: define the interval, measure how long has passed since `startTime` once a chunk is sent, and sleep for whatever remains.

```cpp
auto chunkInterval = std::chrono::milliseconds(20);
// ... send chunk ...
auto elapsed = std::chrono::steady_clock::now() - startTime;
std::this_thread::sleep_for(chunkInterval - elapsed);
```